A search string of 2 to 200 characters, a result limit from 1 to 100 that defaults to 20, an offset of 0 or more that defaults to 0, and Markdown as the default output: these are the input rules for the user search tool in the complete example of the mcp-builder Python MCP Server Implementation Guide (`anthropics/skills`). They appear as `min_length=2` and `max_length=200` on the required `query`, `ge=1` and `le=100` on `limit`, `ge=0` on `offset`, and the enum member `ResponseFormat.MARKDOWN` on `response_format`. The Pydantic model holding them is `UserSearchInput`, configured as follows:

```python
model_config = ConfigDict(
    str_strip_whitespace=True,
    validate_assignment=True
)
```